A `400` and a `404` point to different mistakes when a Claude Enterprise Plugins API request addresses a plugin version in its URL. Getting `404` means the value had the right shape, starting with `pluginver_`, yet the plugin named in the path has no such version. Getting `400` means the `pluginver_` prefix was missing. Both rules apply to the `{version}` path segment, where the only unprefixed value ever allowed is the word `latest`, on those endpoints that support it.